**Q: Where do the Claude Tag gateway sample's authorization logs go, and will they clash with my app's existing logging setup?**

The gateway in anthropics/claude-tag-wif-gateway-sample writes one JSON line per authorization decision to standard error through Python's `logging` module, under the logger name `gateway.access`. Accepted requests log at INFO with the verified subject and principal. Rejections log at WARNING with a reason. The token is never written. If your process already configures logging, the gateway adds no handler of its own, and its lines go through your existing handlers with the `gateway.access` logger set to INFO.